Input tokens are reported in separate fields in a Claude usage report: `uncached_input_tokens`, `cache_read_input_tokens`, and two nested counts, `cache_creation.ephemeral_5m_input_tokens` and `cache_creation.ephemeral_1h_input_tokens`. The same object also gives `output_tokens`, `total_tokens`, `requests` and `server_tool_use.web_search_requests`. That object is `usage`, found on each row in the `data` array returned by `GET /v1/organizations/analytics/usage` in the Usage and Cost Analytics API (beta). At the top level, the response adds `data_refreshed_at`, `has_more` and `next_page`.